An edit to `agents/financial-assistant.md` in Anthropic's copilot-kit-ag-ui quickstart takes effect in two steps: publishing the new agent version, then restarting the server so that it pins that version. Publishing uses the bare command:

```sh
ant apply --yes
```

First-time setup is longer. It begins with `npm install` and ends with `npm run dev`, which puts the web app on port 5173 and the server on port 8787. In between comes a single run of the provisioning command, on ant 2.0 or later and with `--yes` when no terminal can show the confirmation prompt: `ant apply --yes agents environments`.